**Egress allowlisting as a defense against prompt injection**

Prompt injection is an attack in which someone hides instructions inside content that an AI agent reads, and the agent follows the attacker instead of the user. In "Zero risk isn't the job: a CISO's guide to agentic AI," Anthropic Deputy CISO Jason Clinton names egress allowlisting as the strongest control against it. The control has two parts. All traffic leaving the agent's execution environment passes through a proxy that the environment cannot reconfigure or bypass, and only destinations the organization chose are reachable.

Clinton's reasoning starts after the compromise. An attacker who has taken over an agent through something it read still has to get data out. When outbound requests can reach only chosen domains, there is nowhere attacker-controlled to send anything.

Claude Cowork applies this in its remote sessions. Everything leaving the sandbox, the isolated environment where the agent loop runs, goes through a mandatory proxy that the sandbox cannot reconfigure or bypass, and only allowlisted destinations can be reached. Claude Managed Agents includes the same feature.

The same guide warns against a different kind of control: elaborate scaffolds with meticulous prompts. Clinton argues that greater model intelligence enables more degrees of freedom and makes such scaffolds obsolete. An organization that leans on them for control will see them cut out of agents in future generations of internal applications and will be left without a control point. His advice is to design the security program for where the model will be in six months, because a program designed for what the model can do today is already behind by the time it launches.